**Estimating spend for a book-length generator. Do I count one charge per turn, or per call? And what if a continuation fails and I send it again?**

Count per call. With Resumable Messages, the Claude API beta that uses the `resumption-2026-10-08` header, one assistant turn can take many requests, and the API bills each request that it serves. Retries are included in that. Each resuming request also counts the earlier output as input. Because a turn can pause many times, set a budget for the turn and stop at your own limit. Resending a failed resuming request has a second effect beyond the bill: a retry can run server tools again. Take that into account before you resend automatically in a turn that uses server tools.